**Since the State of Maryland runs it, the funding database in Maryland Community Compass only lists state grants, doesn't it?**

No, it is broader in both who provides the money and what form the support takes. The Find Funding feature of Maryland Community Compass aggregates thousands of programs from more than 100 sources, and those programs are federal and philanthropic as well as state-run. Grants are one of several categories: the collection also spans loans, tax credits, and technical assistance. The platform's Claude marketplace listing describes it as one of the most comprehensive databases of public and private funding in Maryland.